**Need to examine a file's binary content with Inference hooks?**

Byte-level inspection of a file can't be done from the conversation transcript that a Claude Enterprise organization's AI security server receives. In a prompt frame, an attached file is reduced to a name, a media type, a size, and any available text (`file_name`, `media_type`, `size_bytes`, `text`). Images and other binary parts of tool output become placeholder markers inside `tool_result`. The one Inference hooks frame able to carry bytes is the file frame, delivered before the file is stored when **Check files** is on and a file check covers that file.